**Q: If the auto mode classifier in Claude Code keeps blocking things, it eventually hands control back to me, right?**

Yes. Auto mode sends each tool call through a classifier that blocks actions it judges irreversible, destructive, or aimed outside your environment. After a block, according to Anthropic, Claude usually finds a safer way to proceed on its own, or it asks you directly for the go-ahead. If it can't make progress, Claude Code falls back to manual approvals. Two thresholds define that point: three blocks in a row, or twenty blocks across a session. Reaching either one returns you to approving actions yourself.